**Q: I remember reading that a Claude Code release cut CPU use by more than a third while responses stream. Did I get that right?**

You did. According to the Claude Code changelog, version 2.1.191 reduced CPU usage during streaming responses by about 37%, written there as "~37%". The method was coalescing text updates to 100ms, that is, grouping incoming text updates at 100ms intervals. The figure is the changelog's own approximate claim, and it applies to CPU usage while a response is streaming, not to all of Claude Code's activity. The same release also reduced long-session memory growth from the terminal output cache.